Reading the transcript of one particular Cowork session that began on claude.ai web or mobile takes a request naming that session. Claude Enterprise organizations make it through Anthropic's Compliance API, in a beta announced on August 3, 2026. The session goes in the `{session_id}` placeholder, and the path ends in `messages`:

```
GET /v1/compliance/apps/sessions/remote/{session_id}/messages
```

Each call to this endpoint yields a single session's transcript.